**The policy document in "Content policy enforcement with Claude"**

The Claude Cookbook guide "Content policy enforcement with Claude" starts from a policy document written as numbered prose clauses for human readers, the way policy teams write. A compiler stage, in which Claude does the translation, turns each clause into one or more machine-checkable rules over the extraction schema, the set of typed fields pulled from the content. When a clause can't be reduced to the available fields, the compiler has to say so explicitly. The sample policy is synthetic and is not compliance guidance.